**I've written a few skills for Claude already. What did Anthropic think the Word document example got right?**

Anthropic's article "How to create Skills" (November 19, 2025) gives three reasons for calling the DOCX skill strong. The first is a clear decision tree that routes Claude to the right workflow based on the type of task. The second is progressive disclosure, which means that the main file stays lean and detailed implementation files are referenced only when needed; the skill's `ooxml.md` file of about 600 lines is one such reference. The third is its concrete good and bad examples, which show exactly how to implement complex patterns like tracked changes, for instance marking only "30" and "60" when "30 days" becomes "60 days".